**Bad replies that can stop enforcement**

A video production company's AI security server, connected to Claude Enterprise through Inference hooks, is supposed to answer each request with an allow or deny verdict. After a proxy change, the settings page lists an entry showing `HTTP 413` · `1.3 MB`, and the developer wonders how serious it is.

That detail belongs to a `DlpWebhookStatusError`, which can show the status the server returned and the size of the request body Anthropic sent. Three errors about the server's reply count toward the circuit breaker, which stops enforcement after sustained failures:

* `DlpWebhookTimeoutError`: no verdict within the configured timeout.
* `DlpWebhookStatusError`: any HTTP status other than 200, redirects included.
* `DlpWebhookResponseError`: a 200 whose body isn't a valid verdict or is larger than 64 KiB.

Outside shadow mode, where no error counts, repeated 413s can trip the breaker. The server needs to accept the full request size.